Before launching a tutoring app, a developer wants to confirm where the readable records for her review team will be delivered. She has turned on Enterprise Frontier Safeguards (EFS), in beta, for a workspace on Claude Platform on AWS.

The Claude Console shows the answer. On the Workspaces page (`https://platform.claude.com/settings/workspaces`), select the workspace and find **Cases, transcripts** under **Data retention**. It should show the bucket selected under **Safety Case and Transcript storage**, the setting that determines where Anthropic sends Transcripts and Safety Cases for your team to read.

If **Cases, transcripts** is missing or shows another bucket, contact your Anthropic account team before sending real traffic. The check matters because Anthropic Human Review is always off with EFS, which makes reviewing Safety Cases the job of her own team.